Harvey Intake is an artifact, meaning an interactive tool used in Claude, that Harvey built for the Claude for Legal gallery. It gives business users one place in Claude to send legal questions and requests. Routine questions are answered from Legal's own guidance in Harvey. The rest are routed to a lawyer, and the lawyer's reply comes back in Claude.